A nurse educator finishes a Claude Academy course on her laptop. A survey asking for her opinion of the course appears, a colleague calls her away, and she shuts the tab without sending it. Later she wonders whether skipping the survey cost her the credit.

It didn't. A Claude Academy completion badge has no connection to the feedback form at the end of a course. Academy issues the badge at the moment the final required quiz is passed, which comes before any feedback step.

She can confirm this on the Your learning page, where the badge should already be listed. If it's missing, which can happen when Academy couldn't pre-fill her name, she opens the course and claims it. Her quiz passes are stored either way.